`type`, `key` and `hold_key` are the keyboard tools of the beta computer toolset (`computer_toolset_20260801`) in the Anthropic TypeScript SDK, yet turning them off leaves key presses possible. A click, scroll or drag can carry a `text` field, your driver still receives it, and it can press any key. Have your `confirm` approval callback ask about such calls as well. Inside the callback, where `ctx` is a `BetaComputerConfirmContext`, this check detects them:

```ts
const pressesKeys = 'text' in ctx.input && !!ctx.input.text;
```